**Restrict organization creation**

Restrict organization creation is a setting on Claude Team and Enterprise plans that, together with a verified email domain, stops new personal Claude accounts on the organization's domain. The organization verifies its email domain and turns the setting on. From then on, nobody can create a new personal Claude account with a work address. People join the organization's account by invitation, invite link or organization discovery (a prompt to join that staff on the domain see at signup).